A vendor's support agent asks an administrator at a nonprofit, "Exactly which issuer did you ask us to trust?" She set up the automatic connector access weeks ago and never wrote it down.

Claude's Compliance API has the answer in `GET /v1/compliance/activities`. The `mcp_server_managed_auth_issuer_registered` activity records the request to an MCP server's authorization server under enterprise managed authorization (auto-connect), and its `identity_assertion_issuer` field names the issuer that the server was asked to trust. When `managed_auth_mode` is "claude", that is Claude's issuer for the organization. When the mode is "sso", it is the issuer of the organization's identity provider.

She filters with `activity_types[]=mcp_server_managed_auth_issuer_registered` and finds the server by `mcp_server_id`. The field is always present when `outcome` is "success". For other outcomes it appears only when the request may have reached the authorization server.